Seasonal staff come and go at a garden center, and its part-time developer wants to add them to the shop's Zoom Phone shared line group in spring and remove them in autumn, sometimes one person, sometimes a batch. He expects separate permissions for single and batch removal. The Zoom plugin for Claude shows otherwise in its granular scopes reference, a file in anthropics/knowledge-work-plugins mapping Zoom API endpoints to OAuth scopes.

"Add members to a shared line group" uses `phone:write:shared_line_member:admin` or `phone:write:shared_line_member:master`. Both "Unassign a member from a shared line group" and "Unassign members from a shared line group" use the same scope, `phone:delete:shared_line_member:admin` or `phone:delete:shared_line_member:master`. Two scopes therefore cover his three endpoints. The resource is `shared_line_member`, without the word "group" in it.